`httpx2.alias_httpx()` makes `import httpx` resolve to `httpx2`, the HTTP library that the Anthropic Python SDK v1 is built on, for the whole process. It repairs libraries that observe or stub HTTP traffic by patching `httpx`, such as OpenTelemetry's `HTTPXClientInstrumentor`, Sentry's `httpx` integration, `respx`, `pytest-httpx` and `vcrpy`. These can fail silently after the upgrade from 0.x, since the SDK no longer uses `httpx`. The call must run before anything else imports `httpx`, so an application places it at the top of its entry point.

```python
# the very first lines of your entry point
import httpx2

httpx2.alias_httpx()
```